Sample requests copied into a wine importer's market digest carry different date-stamped names for what looks like one internet lookup feature. The developer wants to know which name to keep.

Each name is a version of the Claude API's web search tool, given as the tool's `type`. There are three:

- `web_search_20250305` is basic web search.
- `web_search_20260209` adds dynamic filtering, in which Claude writes and runs code to trim search results before they enter the context window. Dynamic filtering works with Claude 4.6 and later models and Claude Mythos Preview.
- `web_search_20260318` adds control over response inclusion, intended for agentic workflows.

A digest that runs many searches benefits from either of the two later versions, since both filter results. For a quick lookup without filtering, the basic version is enough:

```json
{"type": "web_search_20250305", "name": "web_search"}
```